**The default AWS credential provider chain in the Go and Java SDKs**

The default AWS credential provider chain is the credential source that the Anthropic Go and Java SDKs use when calling Claude on Amazon Bedrock (`bedrock-runtime`). Each language turns it on with one expression. Go hands `bedrock.WithLoadDefaultConfig(context.Background())` to `anthropic.NewClient`, and Java hands `BedrockBackend.fromEnv()` to the `backend` method of `AnthropicOkHttpClient.builder()`.

```go
client := anthropic.NewClient(
	bedrock.WithLoadDefaultConfig(context.Background()),
)
```

```java
AnthropicClient client = AnthropicOkHttpClient.builder()
    .backend(BedrockBackend.fromEnv())
    .build();
```